Deep in a long refactoring conversation in VS Code, Jun wanted Claude to adjust his Claude Code configuration. He had learned to avoid doing so mid-task, because the command for it consumed so much of the conversation's room that little was left for his code. His workaround was a separate throwaway chat.

The command is `/update-config`, and its cost fell sharply in Claude Code 2.1.359, released on January 5, 2027. In the desktop app and in VS Code, `/update-config` went from using 120,000 tokens of context to about 14,000. Context is the text Claude holds in view during a conversation, measured in tokens, so the change leaves roughly 106,000 more of them for Jun's work. The release reported this saving for the desktop app and VS Code specifically.